Claude Sonnet 4.5 entered deprecation on September 30, 2026, when Anthropic also scheduled its retirement on the Claude API for November 30, 2026. The affected model ID was `claude-sonnet-4-5-20250929`. Anthropic recommended migrating to Claude Sonnet 5.5 (`claude-sonnet-5-5`), which had launched two days before the deprecation was announced.